**`Can't save this conversation` and `Can't save conversation to <folder>`**

Claude Code shows `Can't save this conversation` or `Can't save conversation to <folder>` when it is unable to save the current conversation. Timing matters: run `/export` before you exit to keep a copy. Then look at the folder path in the message. If a file blocks that path, move the file. If a broken symlink (a link whose target can't be reached) blocks it, repair the symlink.